A services firm, a hardware distributor and a SaaS vendor have completely different playbooks, according to Anthropic's Product Counsel plugin. For that reason the plugin treats what the company does as the single most important context, and it has Claude ask that first in the 3-4 minute stretch of setup called "The company." That stretch is Part 1 of `cold-start-interview`, a skill of the product-legal plugin in the GitHub repository anthropics/claude-for-legal.